`<chart-version>` and `<chart-digest>` take the values from your records when you rerun setup on a Helm install of a Claude Enterprise MCP tunnel, after deleting a setup-created certificate authority (CA). Upgrade with no further edit:

```bash
helm upgrade mcp-tunnel \
  oci://us-docker.pkg.dev/anthropic-public-registry/charts/tunnel:<chart-version>@<chart-digest> \
  -n mcp-tunnel \
  -f values.yaml &&
  kubectl -n mcp-tunnel rollout status deployment/mcp-tunnel &&
  kubectl -n mcp-tunnel get pods -l app.kubernetes.io/component=gateway
```

With Argo CD, start a manual sync instead of running these commands.